**EXCEPT and EXCLUDE in SELECT \***

`EXCEPT` and `EXCLUDE` are the keywords that drop a column from `SELECT *`. The SQL dialect reference in the data-context-extractor skill, part of the data plugin in Anthropic's knowledge-work-plugins repository, assigns `EXCEPT` to BigQuery and Databricks SQL and `EXCLUDE` to Snowflake. It says PostgreSQL/Redshift and MySQL have no EXCEPT for column selection, so queries there must list columns explicitly.

```
BigQuery:        SELECT * EXCEPT(column_to_exclude)
Databricks SQL:  SELECT * EXCEPT (column_to_exclude)
Snowflake:       SELECT * EXCLUDE (column_to_exclude)
```